Two teammates on a customer survey analyzer each wrote code to run around Claude calls: one logs, the other measures time. To use both, they are about to merge everything into one large function.

The merge is unnecessary. An Anthropic SDK client can hold more than one middleware, which is code that runs before a request is sent and after its response arrives. Pass all of them when you create the client. With `first` and `second` standing for the two pieces, the syntax is:

| SDK | Registration |
|---|---|
| Python | `middleware=[first, second]` |
| TypeScript, Ruby | `middleware: [first, second]` |
| C# | `Handlers = [first, second]` |
| Go | `option.WithMiddleware(first, second)` |
| Java | `.addInterceptor(first).addInterceptor(second)` |
| PHP | `'middleware' => [$first, $second]` |
| Rust | `.middleware(first).middleware(second)` |

They run in registration order: the request passes through `first` and then `second`, and the response returns through `second` and then `first`.